To save infrastructure effort, a backend developer at a security company pointed every client's requests at one shared retrieval index and one shared cache. The product is a Constrained Offering, meaning a constrained product approved through Anthropic's Cyber Verification Program (CVP), at the Specialized Access tier.

Under the Anthropic Cyber Defender Program Requirements (version 1.0, effective November 16, 2026), such an offering must keep each Approved End Customer's data separate from every other's. The tenant isolation rule calls for logical isolation of each client's Inputs, Outputs, files, artifacts and model context. Model context includes any session, memory, cache, retrieval index, and tool or agent state used with a Program Model, the model named in the company's Offering Approval. The developer must rework the index and cache so that no client's data or activity can reach a model invocation made for another client or affect another client's Output or deliverable.